Cache read pricing for prompt caching falls into three tiers, each a percentage of the model's base input price:

- 10%, the standard rate, which Claude Opus 4.8 pays
- 5% on Claude Opus 5.6, Claude Opus 5.5, Claude Sonnet 5.6 and Claude Sonnet 5.5
- 2.5% on Claude Fable 5.2, Claude Fable 5.1, Claude Mythos 5.2 and Claude Mythos 5.1

No single figure describes cache reads on every Claude model, so the tier has to be looked up per model.